# Briefing: Grafana Labs and Claude

**Who and what.** Grafana Labs is a medium-sized North American software company. It uses the Claude Platform to run Grafana Assistant, a multi-agent assistant through which junior Site Reliability Engineers (SREs), CTOs and everyone in between can reach observability data by conversing in natural language.

**Speed of delivery.** Anthropic's case study gave two figures: under one week to build prototypes, and under eight weeks to reach a full private preview.

**Why integration went quickly.** Maurice Rochau, Senior Product Manager at Grafana Labs, credited Claude's supporting material: "Integration with Claude is easy due to the available docs and best practices." The case study, which named Claude Sonnet 3.7 and Claude Haiku 3 as the main models, also pointed to Grafana's open-source nature. Openly available code, community contributions and extensive public documentation help Claude understand the Grafana ecosystem deeply.

**Effect on customers.** "CTOs and CEOs can query their data like a seasoned SRE," Rochau said. The case study characterized the result as a shift from reactive to proactive observability, in which teams receive analysis and recommendations that identify problems before they escalate.

**Outlook.** Rochau predicted that "AI will greatly shape the observability space." He described a division of labor between humans and agents: "Agents help sift through relevant incidents and data to give a cohesive map of the situation while you focus on delivering fixes." Grafana planned further exploration of Model Context Protocol integrations, with the aim of giving customers more tools for observability challenges.